When a new artifact is published, Claude Code opens the browser automatically. A person who would rather stay in the terminal can turn that off with an environment variable set to `0`, and its name is `CLAUDE_CODE_ARTIFACT_AUTO_OPEN`. Placing it under the `env` key of `~/.claude/settings.json` makes the choice apply every time `claude` runs:

```json
{
  "env": {
    "CLAUDE_CODE_ARTIFACT_AUTO_OPEN": "0"
  }
}
```